Tracing a message back to a particular customer takes your own logging when an application on Claude Platform shares one Enterprise Frontier Safeguards (EFS) user profile across all of its traffic. That shared profile doesn't tell customers apart, which is why each message ID should be logged with your identifier for the customer. As for the profile's ID, every request must go through the workspace with EFS turned on and carry it in this header:

```http
anthropic-user-profile-id: <your user profile ID>
```